**Q: One verification pass, still too many unexploitable bugs getting through. Options?**

Try several independent verifier agents and take the majority vote. That suggestion comes from Anthropic's guide "Using LLMs to secure source code," where a verifier is the agent that checks whether a vulnerability reported by the discovery (bug-finding) agent can actually be exploited. The verifiers can consider different angles or run with different models. The guide also suggests considering a separate judge that decides between the discovery agent's results and the verification agent's results. Multiple verifiers are presented as the step to try when a single pass still lets too many unexploitable findings through.